Fifteen tool names with the prefix `asset_` appear in one Adobe listing in the Claude marketplace. Files and uploads are named in `asset_add_file`, `asset_add_file_check_status`, `asset_initialize_file_upload`, and `asset_finalize_file_upload`. Previews are named in `asset_inline_preview` and `asset_preview_file`, and collaborators in `asset_invite_collaborators` and `asset_list_collaborators`. The remaining seven are `asset_copy_assets`, `asset_create_folders`, `asset_get_presigned_urls`, `asset_search`, `asset_share_link`, `asset_license_and_download_stock`, and `asset_migrate_guest_storage`. All fifteen belong to the plugin Adobe for Claude.